Anthropic Interviewer, the research survey tool on consumer products such as Claude Free, Pro, and Max, may offer a participant the option to make their interview publicly available. For sessions completed on or after September 29, 2026, choosing this option means Anthropic may publish the interview to support open research and public understanding. Publishing carries risks, which Anthropic discusses in a blog post. Opting in does not guarantee publication: Anthropic may decide against sharing or publishing an interview, for example when it does not meet Anthropic's criteria.